Three Fable versions (5.2, 5.1, 5), three Mythos versions (5.2, 5.1, 5), four Opus versions (5.6, 5.5, 5, 4.8), three Sonnet versions (5.6, 5.5, 5) and Haiku 5.5 add up to 14 Claude models that can drive a browser or desktop through the beta browser and computer use SDK toolsets in Python and TypeScript. That complete set is listed in four places: the Claude API, the Anthropic managed and Google managed forms of Claude Models on Google Cloud, and Microsoft Foundry (hosted on Anthropic).